# Comparison checklist: MCP tunnel errors caused by values that disagree

Some failures in a Claude Enterprise MCP tunnel come down to two places holding different values. An Owner can open the tunnel's page from **Organization settings > Tunnels** in claude.ai. For research preview tunnels, the checklist applies on release 3.0.0 or later.

| Message | Logged by | Compare | With |
| --- | --- | --- | --- |
| `refused inner TLS handshake` | Proxy | `tunnel_domain` in the log line | The tunnel's page |
| `no route for host` (Docker Compose) | Proxy | Routes in `config/mcp-proxy.yaml` | Names under `servers` in `config/tunnel-client.yaml` |
| `invalid credential` | Tunnel client | Your tunnel ID and connect token | The tunnel's page |

- [ ] **Domain.** When the logged `tunnel_domain` differs from what the page shows, correct the wrong tunnel domain or ID.
- [ ] **Routes.** Each server name that the tunnel client lists needs its own route in the proxy's file. Add any that are missing, and apply the change afterward.
- [ ] **Tunnel ID.** An ID that differs from the page is fixed with the same domain-or-ID correction.
- [ ] **Token ownership.** A connect token issued for a different tunnel must be replaced. The old token appears on that other tunnel's page. Leave it unrevoked if an install there depends on it.

Matching values don't rule out every cause of `invalid credential`. Three more remain. The tunnel may be archived, which is permanent and means creating a new tunnel with the Helm or Docker Compose setup. It may be a research preview tunnel for chart 2 or earlier, marked "This is a beta tunnel", which needs the upgrade from research preview. Finally, your plan or compliance configuration may rule out tunnels, which is a matter for your Anthropic account team.